`requires_action`, the state of a thread parked on a pending tool call, satisfies the idle condition for archiving in Claude Managed Agents (beta) multiagent sessions. A client can archive such a thread directly, with no `user.interrupt` beforehand. The interrupt step applies only to a thread that is actively running. One exception overrides this: if the thread belongs to a dynamic workflow run and that run is still open, the thread cannot be archived, even when it is waiting on a tool call.